**Is there something that has to be switched on before my company can use organization webhooks?**

*I'm new to the Claude API. A friend at another company can fetch their organization webhook endpoints just fine, so I assumed the beta was open to everyone by now.*

Access is granted one organization at a time. Anthropic turns organization webhook endpoints on for each organization, so your friend's access says nothing about yours. Until Anthropic has turned them on for your organization, requests to `GET /v1/organizations/webhooks/{webhook_endpoint_id}` return `404`, even when they include the required beta header `anthropic-beta: webhooks-2026-10-07`. The feature is in beta, and it isn't available to organizations with HIPAA readiness enabled.